**Briefing: the AWS Core plugin for Claude**

AWS Core is a plugin in the Claude plugin marketplace, listed at claude.com/marketplace/plugins/aws-core. Its stated purpose is to "Build, deploy, and operate applications on AWS." The plugin delivers this through skills, and its short description sorts them into three kinds of work: authoring infrastructure-as-code, using core services, and completing common tasks.

*Infrastructure-as-code.* This term means describing cloud resources in code so that they can be created from those definitions. The AWS Core listing names two tools for this work, CDK and CloudFormation, and says the plugin has skills to author infrastructure with them.

*Core services.* The listing spells out which AWS services its skills cover under this heading:

- Lambda
- API Gateway
- Step Functions
- ECS/Fargate
- ECR
- IAM
- Amazon Bedrock with Knowledge Bases and Guardrails
- AWS Blocks

Amazon Bedrock is the one entry on that list that comes with named additions, since the listing mentions it together with Knowledge Bases and Guardrails. ECS and Fargate appear as a single paired entry, written ECS/Fargate.

*Common tasks.* The third category in the short description is completing common tasks, which the listing names alongside the infrastructure and service skills as part of building, deploying, and operating applications on AWS.